Update Agent (`POST /v1/agents/{agent_id}`), a beta endpoint of Claude Managed Agents, has no required body parameters. Any configuration field that the request leaves out, such as `name`, `system`, `model`, `tools`, `skills` or `metadata`, keeps its current value, so a caller sends only the fields to change. The `version` parameter is optional too, but it is a concurrency check and not a setting: without it, the update is applied unconditionally.